**Design system (Claude Desktop on 3P)**

A design system in Claude Desktop on third-party (3P) is a folder of plain files that gives Claude an organization's brand: its colors, type, logos, and rules. Claude uses it when it creates designs and slide decks. The feature requires Claude Desktop 5.11492.0 or later. The **Artifacts** setting must be on, together with **Design**, **Slides**, or both. Versions before 6.6395.0 are stricter, because **Design** specifically must be on there and **Slides** alone isn't enough.